**Planning to turn on Claude API trace export next sprint. What should I line up with the infra team beforehand?**

OpenTelemetry export from the Claude API has three prerequisites:

1. **The admin role in a Claude Console organization.** Spans go to a destination (an OTLP endpoint plus its authentication details), and adding or changing one takes admin. Someone with the developer role can view destinations.
2. **An OTLP/HTTP endpoint.** It has to accept protobuf encoding, and it has to be at an HTTPS URL on port 443.
3. **Credentials for that endpoint.** An API key for your observability platform is a typical example.

Ask the infra team for the endpoint and its credentials, and find out who holds the admin role if you have only the developer role.